An application that moves a conversation between Claude models has to watch which way it moves. Returning a model's thinking to the same model is allowed, and passing it to a newer model is allowed, but sending it to an older model is not. Anthropic lists this limit on thinking blocks in its changelog entry for Claude Fable 5.1 and Claude Mythos 5.1.